Mei's database team talks in a private Slack channel. She asks @Claude there to get ready for the team's oncall work, and instead of saving anything it asks her to move somewhere else. This is how the claude-tag-oncall plugin's `oncall-init` setup is documented to behave. Setup writes the team's section of the oncall memory, the shared workspace notes that every channel, including new incident channels, starts from. From a private channel that memory is read-only, so setup asks the person to move. The plugin's README says to run it from a public channel. Mei goes to her team's public oncall / monitoring channel, the standing channel where the team's alerts land, and posts "@Claude set up oncall" there so the team's section can be written.